The host key check in Claude Desktop's built-in SSH client consults a single file, the user's `known_hosts`. For SSH remote sessions from Windows devices, this means that the system-wide `known_hosts` file isn't read, and neither is a `RevokedHostKeys` file. Administrators who want the check that `ssh` itself performs should move hosts to the OpenSSH client.